Offering classification is the first step for a platform that gives end customers Enterprise Frontier Safeguards, or zero data retention on certain Claude models. The platform classifies each of its offerings, and the result sets how many user profiles it needs. A user profile is the Claude Platform record that lets Anthropic tell an end customer's requests apart from other traffic under the same organization.